A configuration that mobile device management (MDM) delivers to the Claude Desktop app is locked against user edits, yet two ways of leaving it exist. Signing in to claude.ai lets a user change over to standard Claude Desktop. From version 2.37337.0 on, signing in to any organization that uses the admin console lets the user move the device onto that organization's configuration. To block both, use the MDM profile to restrict the device to one deployment mode, Claude Desktop on third-party (3P), which routes inference through your configured provider.